Working in VS Code, Luis has several Claude Code agents running in the background on a refactor while he chats with Claude about something else. The chat reply heads in the wrong direction, and he wants to cut it off without wrecking the background work.

He can press Stop or Escape. In Claude Code 2.1.286, released September 30, 2026, the VS Code extension changed both so that they end only the current turn. Background agents keep running afterward.

This also means Stop is not the way to halt those agents. When Luis does want one of them to quit, he opens the agent map and stops it there; agents are stopped one by one from that view. This change was listed for the VS Code extension specifically.